WACC, the weighted average cost of capital, is calculated in Task 3 (Valuation Analysis) of the initiating-coverage skill in Anthropic's anthropics/financial-services repository with this formula, where E is the market value of equity, D is debt and V is E + D:

```
WACC = (E/V × Cost of Equity) + (D/V × Cost of Debt × (1 - Tax Rate))
```

Its illustrative example uses 90.9% equity at an 11.35% cost, 9.1% debt at 6.5% pre-tax and a 25% tax rate. The result is 10.76%, rounded to 10.8% for the base case.